Sometimes the setup a Claude workload runs today scores below the required quality on its own eval. The work then starts with finding a combination of model, effort and thinking that does clear the quality bar. Once found, this configuration replaces the current setup as the reference for the remaining comparisons. A measured latency search settles this handling alongside its decision rules, as the case of a baseline that fails the bar.